**Unfamiliar entries in the environment selector**

Local or SSH entries that you never created may show up in the environment selector of Claude Desktop's Code tab. They correspond to the local and SSH folders you worked in most over the last month, and there are at most eight. Desktop itself made these saved environments when you first opened the Code tab in its current layout. Editing and deleting are both allowed.